**`bash` and the web tools next to untrusted input**

`bash` with a credential is a risky holding for a Claude Managed Agents (beta) agent that reads tickets, emails or uploads. Replace it with a custom tool that does one thing and that your application runs. If the agent must keep `bash`, set `always_ask` so that each call is approved. `web_fetch` and `web_search` raise a related concern for an agent that can write files or change records, since pages and search results are written by outsiders. Turn those tools off, or limit them to sites you operate or trust.